The system card at https://www.anthropic.com/claude-fable-5-1-mythos-5-1-system-card reports safety evaluations for two models, Claude Fable 5.1 and Claude Mythos 5.1. Claude Mythos 5.1 offers the same capabilities as Claude Fable 5.1 and shares its specifications and pricing, but it is offered only to organizations verified through Anthropic's verification programs, such as the Cyber Verification Program. Readers interested in either model's safety evaluations open this same document.